Cache hits, meaning reuse of a prompt prefix already stored by Claude prompt caching, do not count against your rate limit. A developer trying to get more out of a rate limit can use that property by choosing a longer cache lifetime. The same choice helps a latency-sensitive application whose next prompt could arrive later than 5 minutes after the previous one. Both goals point to the 1-hour cache, set through `"ttl": "1h"` in `cache_control`.